**Four things to have ready before downloading Zoom recordings automatically**

Four items must be in place before Zoom Meeting cloud recordings can be pulled automatically into your own storage: the `recording:read` scope, a bucket to hold the files (S3, Google Cloud Storage, Azure or similar), an endpoint that can receive webhooks, and cloud recording turned on. This list comes from the partner-built Zoom plugin in the GitHub repository anthropics/knowledge-work-plugins, where it forms the prerequisites of the use case named Recording Download Pipeline.